**I'm new to my team's Sumo Logic setup and honestly don't know how our data is organized. Can Claude look around and figure that out before it searches?**

The Sumo Logic plugin for Claude has discovery tools for this purpose. It can discover three things in your environment: partitions, custom fields and field extraction rules. Each has a matching tool:

- `discovery___listPartitions` for partitions
- `discovery___listCustomFields` for custom fields
- `discovery___listExtractionRules` for field extraction rules

The plugin's marketplace listing places discovery under its Log Search capability and gives the reason for it, which is to build targeted queries. You can ask Claude to list what exists first and then have it write a log query using what it found.